**Sending `always_awake` or `thread` where the mode isn't available**

`always_awake` and `thread` are Claude Tag reply modes, values that set how Claude takes part in a Slack channel, and neither is available everywhere. In the Claude Tag API (beta, Claude Enterprise organizations only), sending one to a channel where that mode isn't available returns `400`. The exception is a channel that already stores that same mode. For example, this update returns `400` on a code channel that stores `automatic`:

```json
{"settings": {"reply_mode": {"type": "thread"}}}
```